**Receivables and payables across four ledgers in the report-builder skill**

Anthropic's Small Business plugin, published in the GitHub repository anthropics/knowledge-work-plugins, includes a report-builder skill that treats accounting ledgers as peers. Its metric families are written against QuickBooks report names, and each other ledger maps to them differently. Accounts receivable (AR) is money customers owe the business, accounts payable (AP) is money the business owes, and aging sorts those balances by how overdue they are.

| Ledger | AR aging | AP |
|---|---|---|
| Xero | `get_aged_receivables` | `get_bills` |
| MYOB | Outstanding customer balances, with at-risk flags | Outstanding payables |
| Zoho Books | `list_invoices` with `status=overdue`, bucketed on `due_date` | Open `list_purchase_orders` plus `list_expenses` with `status=unbilled` |
| NetSuite | Via `ns_runReport` and `ns_runCustomSuiteQL` | Via the same two tools |

Xero's aging call follows the QuickBooks constraint rules, so it needs narrowing arguments such as a top-N cap. Xero's revenue, expenses and net income by period come from `get_profit_and_loss`.

MYOB is read-only and mirrors the QuickBooks shape for profit and loss (P&L) and receivables. Its P&L gives revenue, expenses and net profit with a monthly or quarterly breakdown and a prior-year comparison, and it also provides sales invoice totals and standard payment terms.

Zoho Books has no bill object and no vendor payments, which is why its AP covers only open commitments. Per-customer balances come from `list_contacts` with `filter_by=Invoice.OverDue`, reading `outstanding_receivable_amount`.

NetSuite, which the skill calls common at the larger end of the small-business segment, covers every QuickBooks metric family. It adds item-level cost of goods sold (COGS) and inventory valuation.